**Q: I cloned the ext-apps repo. Where do I put the MCP App skill so Claude Code has it in every project? I switch between a Mac and a Windows PC.**

Copy `create-mcp-app`, the skill that scaffolds MCP Apps, into Claude Code's global skills directory, which makes it available in all projects. On macOS or Linux that directory is `~/.claude/skills/`:

```bash
cp -r ext-apps/plugins/mcp-apps/skills/create-mcp-app ~/.claude/skills/create-mcp-app
```

On Windows it is `%USERPROFILE%\.claude\skills\`, and the PowerShell command is:

```powershell
Copy-Item -Recurse ext-apps\plugins\mcp-apps\skills\create-mcp-app $env:USERPROFILE\.claude\skills\create-mcp-app
```

Both commands copy from the `ext-apps` folder created by `git clone https://github.com/modelcontextprotocol/ext-apps.git`. To verify, ask Claude Code "What skills do you have access to?" and look for `create-mcp-app`.